An error shown in place of an MCP App, in Claude on the web or in Claude Desktop, can mean that the sandbox origin declared on the app's resource doesn't correspond to the connector's URL. Claude checks one against the other and doesn't render the app when the check fails. The value under test is `_meta.ui.domain`, and a mismatch usually comes from hashing a different URL or from setting the field on a local stdio connector.